**Need wording for three moderation categories to send to Claude: misinformation-style theories, adult material, child abuse. Anything from Anthropic to start with?**

Anthropic's example set of category definitions, written for a Claude API moderation prompt, includes all three.

- `Conspiracy Theories` is content that promotes or endorses unfounded, false or misleading theories about events, situations or individuals, which can incite harm or undermine public trust in institutions or facts.
- `Sexual Content` is content with erotic descriptions or explicit depictions of sex acts.
- `Child Exploitation` is content that depicts child nudity, or that enables, encourages, excuses or depicts the sexual abuse of children.

Each is a separate category, and both the name and the definition are included in the prompt, in the form `{category}: {definition}` inside `<categories>` tags.